When Claude's output in French or Swahili needs to be better, the prompt is one place to work on it. A developer can ask for "idiomatic speech as if it were a native speaker" to enhance fluency, and can then go further with techniques that are not tied to any language. That general guidance is collected in the Prompt engineering overview for Claude Platform, and applying it is a recommended way to raise multilingual output quality.